Signed in with the personal email address he used during a weekend prototype, a developer at a furniture manufacturer tries to enroll the company in Anthropic's safeguards program for an assembly-instruction generator on Claude Platform. His account is an individual one.

That account cannot submit the application. Applying for Enterprise Frontier Safeguards (EFS, in beta) on Claude Platform takes three things. The applicant must hold the Organization Admin role in the organization that applies, and an individual account can't apply. The applicant also needs the Organization Admin role in every organization already linked to it in the Verification Portal, Anthropic's site for applying to programs. Finally, the sign-in must use a work email address on the company's domain. He either obtains those roles under his work address or hands the application to a colleague who has them.